To help support staff, a front-end developer named Yuki shows whatever failure text comes back from a sign-in attempt, along with its help link. Her app is a Model Context Protocol (MCP) client on an HTTP transport, and she has so far checked the sender only for successful sign-ins.

Failures need the same check. Under the MCP authorization specification (version 2026-07-28), `iss` validation applies equally to authorization error responses. The `iss` parameter names the issuer of the response, and the client compares it to the `issuer` it recorded from the authorization server's validated metadata before redirecting the browser. On a mismatch, the client MUST NOT act on or display `error`, `error_description` or `error_uri`.

Yuki moves the issuer comparison ahead of her error handling. When the values differ, her app neither shows those three fields nor makes decisions based on them.